Create and continue responses on a message thread say nothing about storage. A message thread is the Claude Messages API beta in which the server keeps a conversation briefly; create starts it and continue extends it. Whether the API stored a given turn becomes known only when the next continue request is sent. Your application should therefore remain the source of truth, holding its own copy of every message, and should include the replay path (resending the full conversation in a new create request) from the start.